**Tag groupings: `tags.claude_project[<key>]` and `tags.claude_apps[<key>]`**

`tags.claude_project[<key>]` (claude.ai Project tags) and `tags.claude_apps[<key>]` are extra values that `group_by[]` accepts on the Claude API's beta endpoint `GET /v1/organizations/analytics/cost`. Together they are limited to 5 tags, which don't count toward the 5 dimensions. With `time_bucket_width` "1h" or "1m", only 1 tag is allowed. Tag grouping cannot be combined with `group_by[]=rbac_group_id` or the `rbac_group_ids[]` filter. It returns a 400 for a parent organization's API key, or where the organization can't use these tags.

```
group_by[]=tags.claude_project[cost_code]
```